A banking team running several live transactions needs to see which deadlines are approaching and which items have gone overdue. It also needs one pipeline view plus a record of milestones, deadlines, action items and status updates for each deal. In the anthropics/financial-services repository that Anthropic publishes on GitHub, the investment-banking plugin handles this job with a skill named deal-tracker.